Egress gateway users on Kubernetes have an image to build each time they upgrade self-hosted Claude Managed Agents. Build the gateway's image, tag it with the same tag that the new release's other images carry, and push it. The gateway counts as a customization, and this step comes back with every upgrade, not only the first one after you enable it.